# Who decides what in Enterprise Frontier Safeguards onboarding

Bringing a customer into Enterprise Frontier Safeguards (EFS) splits responsibility between Anthropic and the platform that serves Claude to that customer. Anthropic supplies an eligibility list, and a customer on it who has a direct agreement with the platform is eligible. The platform then marks the customer's user profile, since the listing alone grants no approval. The final word is Anthropic's: it usually answers within seconds, and the answer can be no even after a mark.

That answer appears on the user profile in `programs.efs.status` (`Programs.Efs.Status` in the C# and Go SDKs), which takes three values.

- `pending` means no decision exists yet. The platform checks again later and meanwhile sends none of the customer's requests to the workspace with EFS on. Anthropic can refuse requests there until it has approved the profile.
- `active` means approved, but one condition remains. The platform moves ahead only when two features, `storage` and `human_review_exemption`, are `active` too.
- `rejected` covers both a declined customer and a withdrawn approval. A second mark leaves the status as it is.

A rejected customer is handled as a customer without EFS, and two other situations lead to the same treatment before any mark is made. One is a customer who lacks a direct agreement with the platform and therefore can't be eligible. The other is a customer missing from the eligibility list, who stays in that category until Anthropic approves them.